Auditing Anthropic's use of your IAM roles needs no setup, while auditing object activity costs extra. For an Amazon S3 bucket serving as customer-owned storage under Enterprise Frontier Safeguards (beta), reads, writes, and deletes of objects get recorded only once you enable data event logging on the bucket, which AWS bills. Role assumptions are logged regardless, each tagged with a source identity that names the kind of work and follows every later call in that session. Find them in AWS CloudTrail **Event history**: 90 days, one region per view, `us-east-2`.